**Runbook: adding a second cloud platform to a Claude Mythos 5 deployment**

Use this procedure when a service that calls Claude Mythos 5 on one platform also needs to call it on another.

**Step 1. Confirm verification.** Only organizations verified through one of Anthropic's verification programs, such as the Cyber Verification Program, can use Claude Mythos 5. An organization that is not yet verified requests access by applying to the program that matches its use case.

**Step 2. Check that the target platform is supported.** Claude Mythos 5 is offered in five places: the Claude API, Amazon Bedrock, Claude Models on Google Cloud (Google managed), Microsoft Foundry, and Claude Models on Google Cloud (Anthropic managed).

**Step 3. Look up the model ID for that platform.** Four platforms share the plain ID, and Amazon Bedrock alone puts `anthropic.` in front of it. A small Python helper captures the rule. Its platform names are our own labels.

```python
PLATFORMS = {"claude_api", "bedrock", "foundry", "gcp_google", "gcp_anthropic"}

def mythos_5_id(platform: str) -> str:
    if platform not in PLATFORMS:
        raise ValueError(f"unknown platform: {platform}")
    if platform == "bedrock":
        return "anthropic.claude-mythos-5"
    return "claude-mythos-5"
```

A move from Microsoft Foundry to Google Cloud leaves the ID unchanged. A move to or from Bedrock always changes it.

**Step 4. Record the effort level that the service depends on.** Effort is the parameter that steers how much the model thinks. On the Claude API it defaults to `high` for Claude Mythos 5 and Claude Fable 5.2, and to `medium` for Claude Opus 5.6, Claude Sonnet 5.6 and Claude Haiku 5.5. These published values are Claude API defaults, so label them that way in the deployment notes. When Anthropic's model comparison shows no default effort for a model, that model doesn't support the parameter.